`2023-06-01` is the Claude API version in which streaming over server-sent events (SSE) got a new format, with three changes. Completions turned incremental, arriving as separate pieces:

```
" Hello", " my", " name", " is", " Claude."
```

Previously each piece repeated the text so far, as in `" Hello"`, `" Hello my"`, `" Hello my name"`. In addition, all events became named events instead of data-only events, and the unnecessary `data: [DONE]` event was removed.